**`httpx2` objects in the `anthropic` Python SDK 1.x**

`httpx2` is the HTTP library underneath the `anthropic` Python SDK 1.x, replacing the `httpx` package that 0.x used. Every HTTP object that a project passes to the SDK or receives from it must come from `httpx2`. That rule includes custom transports, auth flows and event hooks. When project code imports the package directly, add `httpx2>=2.0` to the dependency manifest. Code that uses `httpx` for purposes unrelated to the SDK can stay as it is.

```python
# 0.x
import httpx

# 1.x, for objects exchanged with the SDK
import httpx2
```